**How do I pull a week of Claude Code usage in one Analytics API call? I can't find an end date parameter.**

The Claude Code Analytics API has no range to set: each request to `/v1/organizations/usage_report/claude_code` covers exactly one day. You pick that day with `starting_at`, the endpoint's only required parameter. Despite its name, `starting_at` doesn't open a period that runs forward. Pass it a string with a UTC date written as YYYY-MM-DD, and the metrics you get back belong to that date alone.

```bash
curl "https://api.anthropic.com/v1/organizations/usage_report/claude_code?\
starting_at=2025-09-08" \
  -H "anthropic-version: 2026-10-21" \
  -H "x-api-key: $ANTHROPIC_ADMIN_KEY"
```

To cover a week, request each of the seven dates separately and combine the results. Here `$ANTHROPIC_ADMIN_KEY` holds a Console Admin API key, since the endpoint is part of the Admin API.